Priya builds desktop tools for a small tutoring business and wants video meetings inside her Electron app. She opens the Setup Guide for the Zoom Meeting SDK on Electron expecting a script she can run once and forget. The guide is written for a different purpose: it focuses on integration structure, not one-click install scripts.

The guide belongs to the meeting-sdk skill in the partner-built Zoom plugin, a Claude plugin kept in Anthropic's knowledge-work-plugins GitHub repository, at `partner-built/zoom-plugin/skills/meeting-sdk/electron/examples/setup-guide.md`. Priya will find three parts in it: prerequisites, a minimal setup checklist of five steps, and a security baseline. Together they describe which pieces an integration needs and how they are arranged, such as a backend that generates tokens and the wiring between Electron's processes. She should read it as an outline to implement in her own project.